# How to Prepare a Data Visualization Request in the Claude App

Complete these steps before asking Claude to build dashboards or slides from your organization's program data.

1. **Turn on code execution and file creation.** Check Claude's settings and confirm that this is enabled. It is essential for working Excel dashboards, meaning workbooks with formulas, charts, conditional formatting and interactive elements.

2. **Upload the data as XLSX or CSV.** Give each metric that you track its own column. Include the time period (quarter, month or year), the program name and the specific measurements that matter to your stakeholders. A health nonprofit might include enrollment, completion rate, satisfaction score and cost per participant. Claude's analysis and visuals get richer as the data gets more complete.

3. **Enable the Google Drive integration.** Raw data files are only part of the picture, and the integration gives Claude more information to work with.

4. **Add supporting files.** Click the (+) button in the chat bar to browse files that hold additional information, such as a document of notes about the upcoming presentation and its audience.

5. **Say who will see the result.** Board members, funders and staff are different audiences, and the one you name shapes how complex the visualizations are and what they emphasize.

6. **State your key questions.** Explain which decisions the visualizations will inform and which patterns you want surfaced. For instance, tell Claude that the board wants to see which programs perform best and where results are improving quarter over quarter.

With the setting on, the data uploaded and the context supplied, describe the files that you want Claude to create.